A bioinformatics pipeline written in Nextflow or in Python can be run serverless from inside Claude, with no need for the user to leave Claude to do it. This claim comes from the LatchBio plugin listing in the Claude marketplace. The capability belongs to the Latch MCP, the offering in that listing that lets a user connect Latch to Claude.